**Finding tables by partial name**

A marketing analyst remembers only that the tables she needs start with "campaign". She also suspects that some live in another database on the same Amazon Redshift cluster.

The catalog actions of the Amazon Redshift Data API handle both needs, as the redshift-api skill reference in Anthropic's claude-tag-plugins repository describes. Fields such as `SchemaPattern` and `TablePattern` use SQL `LIKE` wildcards, `%` and `_`, so a `ListTables` request can search by fragment:

```json
{"ClusterIdentifier": "my-cluster", "Database": "dev", "DbUser": "me", "SchemaPattern": "public", "TablePattern": "campaign%"}
```

For the second need there is `ConnectedDatabase`. This field is accepted by `ListSchemas`, `ListTables` and `DescribeTable`, and it lets a caller browse a different database than the one it connects through, which is the cross-database queries case. `ListDatabases` returns the names of the databases available, which tells her where else to look.